**Q: Template written, test questions collected. What next?**

Feed them through Claude, which is step 3 of the prompt evaluation workflow in the Claude Academy course "Claude with Google Cloud's Vertex AI". Take each record in your evaluation dataset (your sample inputs) and merge it with the template to form a complete prompt. With this Python template, each question replaces `{question}`:

```python
prompt = f"""
Please answer the user's question:

{question}
"""
```

Send each complete prompt to Claude and collect the response. Repeating this for every record builds a collection of question-answer pairs. In the course's illustration, "What's 2+2?" is paired with the answer "2 + 2 = 4". Those pairs go to a grader for scoring in the next step.